**Finding the right package name**

Wei, a computer science student, is building a flashcard generator in Java for a course project and wants Claude to write the practice questions. He has guessed at library names such as "claude-java" in his build file, and the build cannot find any of them.

The library he is looking for is the Anthropic SDK for Java, which connects Java applications to the Claude API. It is published on Maven Central, and two names identify it there:

- The group ID is `com.anthropic`.
- The artifact ID is `anthropic-java`.

Build tools combine those names with a version number. Gradle writes them as one colon-separated string, while Maven puts each in its own XML element. With version 3.27.0, the Gradle form is:

```kotlin
implementation("com.anthropic:anthropic-java:3.27.0")
```

His project needs Java 8 or later.